`spend_limit_increase_request` is the `type` of the object returned by the Claude API's beta Approve Spend Limit Increase Request endpoint. Besides `type`, its fields are `id`, `actor`, `created_at`, `period`, `resolution`, `resolved_at`, `resolved_by`, `spend_limit`, `spend_summary` and `status`. The `actor` field identifies who submitted the increase request. The `status` field takes one of three values: `"approved"`, `"denied"` or `"pending"`.